**Why converting a Bedrock stream to SSE breaks Claude Code**

A gateway that normalizes streams into server-sent events (SSE), or replaces the `Content-Type` header on responses, leaves Claude Code unable to parse streaming replies when the client uses the Amazon Bedrock InvokeModel format, selected by `ANTHROPIC_BEDROCK_BASE_URL` with `CLAUDE_CODE_USE_BEDROCK=1`. The affected endpoint is `/model/{model}/invoke-with-response-stream`. In that format Claude Code expects Bedrock's original binary stream, whose content type is `application/vnd.amazon.eventstream`.